`setup.skip` changes value during an Argo CD deployment of a Claude Enterprise MCP tunnel. Values go under `helm.valuesObject` in the `source` block, and any reused values containing `setup.skip: true` need it set to `false` for the first sync. With the "Your own CA" option, where you supply the certificate authority (CA), set `setup.skip: true` after that first sync and sync again. Omitting it lets later setup runs on Argo CD give running pods a certificate that the tunnel doesn't trust.